**Q: The AI model I use handles general questions about my industry nicely, so I figure I can lean on it for our regional rules and shop jargon too. Fair?**

That doesn't follow. Those subjects fall in the limitation zone, the term Claude Academy's AI Capabilities and Limitations course uses for topics where an AI model's knowledge is thin. The zone covers five kinds of topic: rare, post-cutoff (arising after the date the model's training knowledge was frozen), niche, local, and contested. Industry-specific jargon, regional regulations, and something that changed in the last year are typical examples. Strong answers on mainstream questions reflect how often and consistently those topics appeared in training data. For your regional rules, plan to bring the knowledge yourself through context, documents, or search.